A deploy bot for an apartment-maintenance chat service posts an alert: attaching the team's Google Cloud Storage bucket to a Claude workspace through the Admin API returned a 400. In the response, `error.details.error_code` is `storage_verification_failed`, and `error.details.failed_checks` contains an `encryption` check.

For customer-owned storage in Enterprise Frontier Safeguards (beta), that combination appears when the bucket's default key no longer matches the key it had at activation. The repair is to restore the original key using the setup file that set it. Go to the folder used for the original apply and apply again with identical values. Read the plan and confirm that it destroys nothing. Then resend the attach request.

Keep the other key enabled, because objects written under it remain encrypted with it. If the key can't be set back, contact the Anthropic account team.